Reviews of agent sessions for risks in self-hosted Claude Managed Agents can be shut down at two levels. Disabling the feature on the server means editing the settings file so that `risk_detection` has `serve: false`, then applying the change. Paused agents that you want running must be resumed beforehand. Stopping only the checks is done in the console: click **More actions**, then **Turn off risk detection**.